**Grouping skill usage by `rbac_group_id`**

`group_by[]=rbac_group_id` on the Claude API's Get Skill Usage endpoint (Claude Enterprise plan, `read:analytics` scope) breaks usage out per RBAC (role-based access control) group. A user is attributed to every group they held at any point during each covered UTC day. The grouped rows are therefore not an exclusive partition, and their sum can exceed organization-level totals.

```http
GET /v1/organizations/analytics/skills?date=2026-03-02&group_by[]=rbac_group_id
```